The Microsoft Dataverse connector on the claude.com marketplace, which connects AI assistants to data in Microsoft Dataverse, provides eleven tools. In the order the listing gives them, they are `create_record`, `describe_table`, `list_tables`, `read_query`, `update_record`, `create_table`, `update_table`, `delete_table`, `delete_record`, `search`, and `fetch`. These are the tools available to an assistant such as Claude when it queries, creates, updates, deletes, or searches Dataverse data through the connector.